**Q: We already have a working API that my team wrote. Is there a course on making it usable by Claude, or do tutorials assume you're starting from nothing?**

Claude Academy has a course aimed at your situation, at academy.claude.com/courses/build-an-mcp-server. It shows how to build an MCP server for an API that already exists, such as one your own team built. MCP means Model Context Protocol, an open-source standard, and an MCP server is what connects Claude to an API you have access to. With that server in place, Claude can use your team's API in chat, in Claude Code, and in apps you build with the Claude API.